Amara, a backend developer, runs Claude Code with sandboxed commands. She had a habit of glancing just above the text input to see whether a command had been stopped from reaching a website. After an update that spot was empty, even though a package download had clearly failed.

Claude Code 2.1.354, released December 21, 2026, removed the "Sandbox blocked" line above the input and put the information in two other places. Blocked sites show under the command that was blocked, so Amara scrolls to the failed download and reads there which sites it couldn't reach.

The second place applies to commands that run in the background, such as her long test suite. The notice that a background command ended gives the number of blocked sites, so she reads that notice to learn how many there were.